**We already registered a redirect URI at our identity provider for Claude Desktop. That covers Claude Code in the terminal too, right?**

Not in three cases. The terminal needs its own redirect URI when developers sign in through your identity provider to a gateway, when they sign in that way to an Amazon Bedrock proxy (a server entered as **Bedrock base URL** in the Enterprise Admin Console, other than Bedrock's own endpoints), and when they use in-app Workforce Identity sign-in. For these, the Claude Desktop URI doesn't work for the terminal. Add the terminal's URI, which ends in `/gateway-sign-in/callback`, to the application that you registered for the same sign-in in Claude Desktop. Keep both URIs rather than replacing one with the other.